**Set up SCIM provisioning** appears among the tenant-level checks on the Readiness page of the Claude for Government tenant admin portal. Left unfinished, it means that no directory is connected to the tenant. Connecting a directory is optional. A tenant administrator who wants to clear the check does so under **SCIM provisioning**.